**Delete app in the Claude Console (Linked billing, beta)**

**Delete app** is the Claude Console control that removes a Linked billing app, an OAuth app that customers link to their organizations so that requests can be billed to them. It sits under **Danger zone** on the app's **Settings** tab. First save or discard any unsaved changes on that tab. Then click **Delete app**, and confirm by clicking **Delete app** again. The **OAuth apps** page offers a second route, **Delete** in the app's row menu. Claude Platform OAuth is a beta service.